Nature, severity and frequency are the three properties compared with the risk information previously described for a study intervention, and an adverse event inconsistent with that information on any of them is considered unexpected. One role, which the protocol writer fills in, is responsible for the expected-or-unexpected decision. This wording is customizable example text under 8.3.3.3, Expectedness, in FDA-Clinical-Protocol-Template.md, an asset of the clinical-trial-protocol skill in Anthropic's anthropics/healthcare GitHub repository.